**I just added Super.com to Claude and I'm planning a trip. I assumed it only works if I already know which hotel I want. Is that right, or can it help before I've picked one?**

That assumption is mistaken. The Super.com integration for Claude handles both situations, according to its listing in the Claude marketplace. If you already have a hotel in mind, you can ask for the cheapest room at that specific property. If you haven't chosen yet, you can have prices compared across an entire city to find the best value. Someone who has settled on a destination but not a place to stay would use the city-wide comparison, while someone returning to a favorite hotel would ask about that hotel's lowest-priced room.